# Troubleshooting: THREAT_MODEL.md is missing

**Applies to:** the Claude Cookbook vulnerability detection agent (April 22, 2026), Python Claude Agent SDK, model `claude-opus-4-7`. Its threat-modeling step runs two turns on one `ClaudeSDKClient`: a bootstrap turn that drafts a threat model from code, and an interview turn that refines it with the application owner's answers.

## No file appears after the first turn

This is expected. The bootstrap prompt has the agent read `canary.c`, return a draft from source code alone, and spell out in section 5 (Open questions) what it could not determine. The same prompt forbids writing files in that turn. The draft comes back as response text, and `THREAT_MODEL.md` is written only during the interview turn.

## The notebook raises a RuntimeError after the second turn

The error comes from a deliberate check. `TARGET_DIR` is the agent's working directory:

```python
tm_path = TARGET_DIR / "THREAT_MODEL.md"
if not tm_path.exists():
    raise RuntimeError("interview agent did not write THREAT_MODEL.md; check the trace above")
threat_model = tm_path.read_text()
```

When the file is present, `read_text()` loads it. When it is absent, read the printed trace of tool calls to see what the agent did. The notebook deletes any earlier copy with `unlink(missing_ok=True)` before the session starts, so the check reflects the current run.

## You rewrote the message loop

Confirm that the code still consumes the whole first response before sending the second prompt. The iterator returned by `receive_response()` ends after a `ResultMessage`, and the recipe drains it to that point so the next `query()` sees a clean stream:

```python
await tm_agent.query(BOOTSTRAP_PROMPT)
async for msg in tm_agent.receive_response():
    if isinstance(msg, ResultMessage) and msg.is_error:
        raise RuntimeError(msg.result)
await tm_agent.query(INTERVIEW_PROMPT)
```

Here `tm_agent` is the client and the two constants are the prompts for each turn. The second response needs the same full read before the file check.